# Code review: output of a PreModelSwitch hook

A teammate's Claude Code hook for the `PreModelSwitch` event (v2.1.251 or later, run before a requested model switch) was meant to warn people about large switches. It printed this:

```json
{
  "hookSpecificOutput": {
    "hookEventName": "PreModelSwitch",
    "permissionDecision": "allow",
    "permissionDecisionReason": "This switch re-sends about 180k tokens.",
    "additionalContext": "The user was warned about cost."
  }
}
```

**The warning never reaches the user.** Claude Code ignores `permissionDecisionReason` when the decision is `"allow"`. The text appears in the confirmation prompt for `"ask"`. For `"deny"` it is shown as the reason for the block, or returned as the error to a `set_model` request.

**`"allow"` removes an existing check.** Beyond letting the switch proceed, it skips the confirmation Claude Code displays while the prompt cache is warm.

**`additionalContext` does not belong here.** The output shape resembles `PreToolUse`, but PreModelSwitch takes only `"allow"`, `"deny"`, and `"ask"`, and does not accept `"defer"`, `updatedInput`, or `additionalContext`.

Two fixes are possible. For a plain notice, return `{"systemMessage": "..."}` and exit 0, because Claude Code shows a `systemMessage` to the user under any decision. To make the user confirm, return the following, with the number drawn from the `context_tokens` input field:

```json
{
  "hookSpecificOutput": {
    "hookEventName": "PreModelSwitch",
    "permissionDecision": "ask",
    "permissionDecisionReason": "Switching now re-sends about 180k tokens to the new model. Continue?"
  }
}
```

That prompt works only for `/model` in an interactive session; other surfaces treat it as a refusal.

**Other hooks affect the outcome.** When several PreModelSwitch hooks disagree, `deny` beats `ask` and `ask` beats `allow`. The revised hook would override another hook's `"allow"` and yield to a `"deny"`.